**I've got a long release checklist my SDK agent only needs now and then. Should it go in CLAUDE.md, or is that what skills are for?**

That fits a skill. In the Claude Agent SDK, skills are markdown files that supply specialized knowledge and workflows the agent can invoke. What sets them apart from `CLAUDE.md` is the loading schedule. `CLAUDE.md` loads every session, while a skill loads on demand: the agent gets each skill's description at startup and pulls in the full content once it becomes relevant.

Your release checklist would therefore be present only as a description during unrelated work, with the complete text loading when a task calls for it. Save it as `.claude/skills/<name>/SKILL.md`, and keep `CLAUDE.md` for conventions that apply in every session.